**Who gets notified when an EFS storage check fails?**

*I'm sorting out who on our side would hear about a bucket problem. We use our own storage with Enterprise Frontier Safeguards. Do retired buckets trigger anything?*

The recipient depends on your platform. When a check of customer-owned storage for Enterprise Frontier Safeguards (beta) fails, Anthropic usually sends an email to the members of your organization who can manage encryption keys. On Claude Platform on AWS, and on Claude Models on Google Cloud (Anthropic managed), the email usually goes instead to whoever completed your organization's setup.

Buckets in **Draining** status, which a workspace once used and none uses now, are included: a failed check on one usually produces an email too. Because the email is usual rather than guaranteed, avoid making it your only alert.